**Grouping user activity in the Claude Analytics API**

User activity in the Claude API's organization Analytics group can be grouped along one dimension only, `"rbac_group_id"`. That single value is the whole definition of the grouping type, which is called `AnalyticsUserGroupBy`:

```
AnalyticsUserGroupBy = "rbac_group_id"
```

As for the data itself, activity for a user on a given day is held in an object named `AnalyticsUserActivity`.